A Workload Identity Federation profile is the recommended Claude API credential when Anthropic's Terraform provider (`anthropics/anthropic`, in beta) runs inside a pipeline. The job selects the profile by setting the `ANTHROPIC_PROFILE` environment variable to the profile's name. An exported `ANTHROPIC_API_KEY` or `ANTHROPIC_AUTH_TOKEN` silently overrides that selection unless the provider block sets `profile`. In this example, `ci` stands for the federation profile's name:

```sh
export ANTHROPIC_PROFILE=ci
terraform apply
```